**`speed` in the Managed Agents `model` object**

The `speed` field turns on fast mode for an agent in Claude Managed Agents. It belongs to the object form of the agent's `model` field, the same object that carries `id` and `effort`, and it applies on a model that has fast mode. With Claude Opus 5.5, the value looks like this:

```json
{"id": "claude-opus-5-5", "speed": "fast"}
```